**The Resume control for paused agents in self-hosted Managed Agents**

**Resume** is the control on an agent's page in the console of a self-hosted Claude Managed Agents server that puts a paused agent back to work. When the pause came from risk detection (the feature that reviews sessions and can pause agents automatically) or from an administrator, only an administrator can lift it. Other users have to ask one. An agent page that shows no **Resume** at all points to a different cause: risk detection might be off on that server.